In the single agent loop that Anthropic recommends, context still gets loaded, but the agent manages it. A code step that rewrites the plan from a catalog of rules is no longer needed, because the model decides each step. Ordering and domain procedure move into skills, which the agent loads fully only when needed. Hard limits such as validation and approval gates move into tools, as does anything arising mid-conversation, such as memory lookup. Code may still load cheap, almost always relevant context like an entity resolution step, and handle payload construction, stream parsing or resuming a clarification inside tools the loop calls.